**I'm building a browser agent with Claude in TypeScript and went looking for the click and navigate input types next to the toolset base class. Aren't they all in one helper module?**

They're split across two paths in the Anthropic TypeScript SDK, where the browser toolset class is in beta. `@anthropic-ai/sdk/helpers/beta/toolsets` has the base class `BetaAbstractBrowserToolset20260801`, the `ToolError` class, and the result, options, and context types. The per-action input types live in `@anthropic-ai/sdk/resources/beta`.

```typescript
import {
  BetaAbstractBrowserToolset20260801,
  ToolError,
  type BetaBrowserNavigateResult,
  type BetaBrowserToolsetOptions,
  type BetaScreenshotResult,
  type BetaToolsetCallContext,
  type BetaURLContext
} from "@anthropic-ai/sdk/helpers/beta/toolsets";
import type {
  BetaBrowserLeftClickInput,
  BetaBrowserNavigateInput,
  BetaBrowserScreenshotInput
} from "@anthropic-ai/sdk/resources/beta";
```

The base class and `ToolError` are imported as values, because you extend the first and throw the second. Everything else is a type import.